An operations manager at an advertising agency oversees designers who generate visuals for several clients at once. At the end of each month she is asked which client work consumed the most budget, and she has no clear answer. Files are scattered, and it is unclear who is responsible for what.

Higgsfield AI's Claude Marketplace listing describes team features that match this problem. On Higgsfield, an AI creative production platform, work is kept organized in shared projects, with clear roles and pooled credits. Credit usage can be tracked in three ways: by project, by model, and by team member. The stated purpose is to let a team see where its budget goes. If the manager keeps each client's work in its own shared project, she can look at credit usage for that project, for each model, and for each designer.